`client.beta.sessions.create` in the Python SDK takes a `vault_ids` list, and that list decides which stored credentials a Claude Managed Agents session can use. A vault is the collection of credentials registered for one end user, and each entry in the list is a vault's ID. The reference is set per session, at creation. Managed Agents and vaults are in beta under the `managed-agents-2026-04-01` header.

```python
session = client.beta.sessions.create(
    agent=agent.id,
    environment_id=environment.id,
    vault_ids=[vault.id],
    title="Alice's Slack digest",
)
```

Other SDKs spell the parameter differently: `vaultIds` in Java, `vaultIDs` in PHP, `VaultIds` in C# and `VaultIDs` in Go.